# `__main__.py` and `loop.py` in computer-use-best-practices

`computer_use/__main__.py` is the CLI entrypoint of the computer-use-best-practices project in anthropics/claude-quickstarts, and it contains the functions `build_tools()` and `build_system_prompt()`. Its neighbor `computer_use/loop.py` implements the streaming sampling loop and retry. The same file wires in the advisor, an experimental tool that lets the executor model consult a more capable model, and compaction, the API's server-side summarization of the conversation.

```
computer_use/
  __main__.py           CLI entrypoint, build_tools(), build_system_prompt()
  loop.py               streaming sampling loop, retry, advisor/compaction wiring
```